**I got `servers of another release are still running` while upgrading self-hosted Claude Managed Agents. I thought I'd stopped everything. Is my database half-migrated now?**

Your database is unchanged. That log message means the migration was refused, so there is no partial schema change to clean up.

Repeat the upgrade from the "Stop running work" step, and make sure that every server stops this time. A server that didn't shut down cleanly still counts as running for 20 seconds, which can explain the message when you believe everything is down. If that happened to one of yours, wait 20 seconds before continuing.